Ranked from cheapest to most expensive, a million tokens on this model costs $0.20 when read from the prompt cache, $2 as ordinary input, $2.50 when written to a 5-minute cache, $4 when written to a 1-hour cache, and $10 as output. Input and output drop by 50% on the Batch API, which works out to $1 and $5 per million tokens. These rates belong to Claude Sonnet 5.